Token-efficient tool use is an implementation of tool use on the Claude Platform that Anthropic released on February 24, 2025. Its stated effect was better overall performance when using tools with Claude. The release shared its date with the launch of Claude Sonnet 3.7 and with updated versions of the bash, text editor and computer use tools.